A coffee roaster wants the image he approves today to be the same one that goes out with his scheduled post, and to still load when it does.

The canva-creator skill in Anthropic's small-business plugin has Claude export every successful candidate design to a permanent PNG, firing a row's exports in parallel. There are two routes. Over REST, Claude requests an export with `format.type: "png"`, polls until success and captures `urls[0]`:

```
POST /v1/exports
GET /v1/exports/{job_id}
```

With the Canva MCP connection, it calls the `export-design` tool with the design ID instead.

These permanent URLs are the ones embedded in previews and attached later to the HubSpot post. The thumbnail in Canva's autofill response is never used downstream; the skill notes that those thumbnails expire within minutes.